Two different documents kept showing the same text in Hana's research tool. She traced the bug to her Model Context Protocol (MCP) client, which filed stored answers under the method name alone, so every `resources/read` call returned whichever file had been fetched first.

The MCP specification (version 2026-07-28) defines the cache key that fixes this. A cached response is identified by the request method together with the request parameters that affect the result. For `resources/read` that includes the `uri`; for paginated list requests it includes the `cursor`. Clients must not serve a cached response for a request whose method or parameters differ from the request that produced it. Hana changes her key to combine the method with those parameters, so two different `uri` values get two entries, and page two of a `tools/list` call is never answered with page one.